Nadia, a nurse educator building a quiz tool for her trainees, has just finished one round with AI and has a rough draft on screen. She is tempted to fire off another request without considering how the first one went.

The reflection step of the 4D Framework exercise in Claude Academy's AI Fluency for Builders course fits this moment. The framework's four competencies are Delegation, Description, Discernment, and Diligence. After a first round with AI, learners look at what they got back and consider which competency felt natural and which caught them off guard. They also note one thing they would do differently on the next pass.

Nadia might find that Description, explaining her needs, came easily, while Discernment, evaluating the output, surprised her. Her one change could be reading every quiz answer before accepting the draft.